**use-case-triage without a configured profile**

The `use-case-triage` skill in Anthropic's claude-for-legal `privacy-legal` plugin offers two choices when its config file, `~/.claude/plugins/config/claude-for-legal/privacy-legal/CLAUDE.md`, is missing or contains `[PLACEHOLDER]`. The user can run `/privacy-legal:cold-start-interview`, which takes 2 minutes and configures the practice profile. Alternatively, the user can say "provisional" and get a triage against generic defaults: US jurisdiction, middle risk appetite, lawyer role, no playbook. Every output is then tagged `[PROVISIONAL — configure your profile for tailored output]`.